A travel-planning service has its fare lookup working: the agent asks for prices, the backend fetches them, and the developer now holds a string with no clear way to hand it back as the reply to that request. In Claude Managed Agents (beta), the lookup is a custom tool, meaning the client runs it, and the request arrived as an `agent.custom_tool_use` event. The answer is a `user.custom_tool_result` event sent to the same session. Its `custom_tool_use_id` is the ID of the requesting event, which ties the answer to the call. In Python:

```python
client.beta.sessions.events.send(
    session.id,
    events=[{
        "type": "user.custom_tool_result",
        "custom_tool_use_id": event.id,
        "content": [{"type": "text", "text": result}],
    }],
)
```

In this call `event` is the `agent.custom_tool_use` event and `result` is the fare text. The `content` field is a list holding a text block.